Say Claude calls a slow custom tool, `run_tests`, along with a quick tool in one response, and you don't want the 4-minute test run to hold everything up. With async tools on the Claude Messages API, and the wait tool declared in `tools`, reply right away in a single message. The quick call gets its ordinary result. The `run_tests` call gets a running result as its first answer: a `tool_result` block whose `status` is `"running"`.